Team size, burn rate, runway and compensation are all written out in the planning prompt of the Claude Cookbook's chief of staff notebook, along with the instruction "Use the company context provided above - do NOT ask clarifying questions". The prompt is this explicit because the chosen model prefers explicit information. That model, picked for the Claude Agent SDK's plan mode (`permission_mode="plan"` in Python) for its strength at complex planning, is Claude Opus 5.5, with the ID `claude-opus-5-5`.